A cloud administrator at a logistics firm runs Claude Code through Amazon Bedrock. Going over last year's upgrades, he needs to work out when the default Sonnet model changed for his developers.

Three Claude Code releases tell the story. Version 1.0.88 updated the Bedrock default Sonnet model to Sonnet 4. Version 2.0.1 skipped the Sonnet 4.5 default model setting change for both Bedrock and Vertex, so that change did not apply to them at that point. Version 2.0.8 then updated the Bedrock default Sonnet model to this identifier:

```
global.anthropic.claude-sonnet-4-5-20250929-v1:0
```

For his timeline, 1.0.88 marks the move to Sonnet 4, and 2.0.8, rather than 2.0.1, marks the update to the Sonnet 4.5 identifier on Bedrock.